**Why some middleware misses the retries of refused Claude requests**

When custom middleware sees the original request but not the retry after a refusal, ordering is the cause: retries reach only the middleware that was registered later than the component issuing them. Placement has a second effect, since a cloud platform's client rewrites requests and the retrying component should get the request ahead of that rewrite. Client-level registration achieves this. Both points apply to the Claude SDKs' beta client-side refusal fallback middleware.